Gabriel administers agents for an e-commerce shop, and he keeps a text file that maps long IDs to notes like "this one is production." He would like the credential stores themselves to tell him which is which.

Looking one up with the Claude API's beta Retrieve a Vault endpoint, `GET /v1/vaults/{vault_id}`, returns descriptive fields. A vault stores credentials that Claude Managed Agents use during sessions. These fields come from Anthropic's example response:

```json
{
  "created_at": "2026-03-15T10:00:00Z",
  "display_name": "Example vault",
  "metadata": {
    "environment": "production"
  },
  "updated_at": "2026-03-15T10:00:00Z"
}
```

Here `display_name` is a name a person can read, `metadata` is an object of keys and values, and `created_at` and `updated_at` are timestamps. Gabriel can read these from the response to tell his vaults apart.